**Can I get alerted when an agent session runs out of budget? And will it spam me?**

Subscribe to `session.budget_reached`. In Claude Managed Agents (beta), this webhook fires when a session reaches its budget and pauses.

Repeated firing is limited: the event triggers at most once for each budget value you set. Changing the budget arms it again. Suppose a session has a budget of `"500"`, which means $5 because the amount is in cents. Reaching it pauses the session and triggers the event. If you then change the budget to `"1000"` ($10), the event is armed again and can fire when the session reaches the new value.